**If I turn off local MCP servers in Claude Desktop, our own company plugins are exempt, aren't they? I only want to block servers that people add themselves.**

They aren't exempt. Setting `isLocalDevMcpEnabled` to `false` in the Claude Desktop policy, which your device management tool installs on macOS and Windows computers, has three effects:

- Members can't add local MCP servers to chat or Cowork.
- Local MCP servers that plugins provide stop loading, including those from plugins your organization distributes.
- Claude Desktop skips the setup that connects it to the Claude in Chrome extension.

Anthropic's sample policy for Cowork (local mode) under the HIPAA configuration on Claude Enterprise sets this key to `false`. Your organization decides whether that fits its environment.